**The generate-changelog command in the Claude Agent SDK for Python repository**

The anthropics/claude-agent-sdk-python GitHub repository holds the Python SDK for Claude Agent, the package installed with `pip install claude-agent-sdk`. It also contains a custom command file at `.claude/commands/generate-changelog.md`. The file is written in Markdown and has two parts: a frontmatter block, meaning the settings between two `---` lines at the top, and a body of plain-language instructions addressed to Claude.

The frontmatter reads in full:

```
---
allowed-tools: Edit, Bash(git add:*), Bash(git commit:*)
description: Generate changelog for a new release version
---
```

The `description` line states the command's purpose: "Generate changelog for a new release version". The `allowed-tools` line restricts the command's tools to three entries. `Edit` permits file edits, `Bash(git add:*)` permits `git add` shell commands, and `Bash(git commit:*)` permits `git commit` shell commands.

Those three entries match the work that the body describes. The body opens with "You are updating the changelog for the new release" and asks Claude to change CHANGELOG.md, which is a file edit. It closes by asking for a commit once CHANGELOG.md has been updated, and the two git entries cover that step. The commit message is prescribed: "docs: update changelog for v{new_version}", in which `{new_version}` stands for the version being released.